**Reaching outside services from Claude Cowork**

A server that cannot be reached over the public internet from Anthropic's IP ranges does not meet the requirement for a custom connector in Claude Cowork. Traffic to external services in Cowork travels through Anthropic's cloud, so being on the same local network as the server does not help. This routing applies to connectors, the links between Claude and services such as Gmail, Slack, DocuSign, and Google Drive. Plugins can include connectors in their package, which spares the user from connecting every service for a workflow individually.